The cheapest route to a passing result on Anthropic's 134-task internal coding benchmark, run on Claude Managed Agents, involved no subagents: Claude Opus 5.5 alone at `low` effort spent $2.92 USD for each success. Delegating to Claude Haiku 5.5 subagents came next, at $4.81 USD when the orchestrator had a delegation prompt and $4.86 USD when it had none. Most expensive, at $6.63 USD, was Claude Opus 5.5 alone at `medium`. The metric being ranked is cost per passed attempt.